A technical writer's Claude plugin has been in his organization's library for a month. He improved it yesterday, yet colleagues who installed it from the library say it behaves just as before.

After a version of a plugin is published on a Claude Team or Enterprise plan, later edits reach the organization only when the creator publishes again. He needs to open the plugin from his plugins list and select **Publish to org** once more. What happens on selecting it depends on the organization's **Publishing** setting: **Requires review** waits for an Owner's approval, while **Open** publishes without review, after the security scan passes where the organization scans what members publish.

Direct sharing behaves differently. People he added through **Share** who have the plugin turned on get his new version wherever they use Claude.